A knitting pattern generator streams instructions to the screen, with a box for the expert model's construction tips and a running token meter. The developer's handler waits for fragments to stitch together, so the tips box stays empty, and the meter never counts the expert.

The tips come from the advisor tool (Claude Messages API, beta header `advisor-tool-2026-03-01`), whose advisor sub-inference does not stream. When the call completes, the `advisor_tool_result` block arrives fully formed in a single `content_block_start` event. No deltas follow for it, so the handler should read the block from that event. Output from the executor, the model writing the pattern, then resumes streaming.

The meter needs a different event. A `message_delta` follows with an updated `usage.iterations` array that reflects the advisor's token counts, listed under `type: "advisor_message"`. Top-level `usage` fields count executor tokens only.